Does the use substitute for the original or harm a derivative market? How much of the work is taken, and is it the heart of the work? Is the work factual or creative, published or unpublished? Is the use commercial, transformative, or a form of criticism, comment, news reporting, teaching, scholarship or research? These questions correspond to effect on the market, amount and substantiality, nature of the copyrighted work, and purpose and character. Together they are the four factors of the fair-use gate in `/ip-legal:takedown`, the ip-legal plugin's DMCA skill in Anthropic's claude-for-legal repository.